**We run on Claude Platform on AWS. I figured I'd delete a telemetry destination with the same `api.anthropic.com` call and a Bearer key. Is that right?**

The AWS form of the request is different. On Claude Platform on AWS, you send it to a regional host and sign it with AWS Signature Version 4 (SigV4) using your AWS credentials. It also carries a session token header and a workspace ID header:

```bash
curl https://aws-external-anthropic.$AWS_REGION.api.aws/v1/organizations/telemetry_destinations/$DESTINATION_ID \
    -X DELETE \
    -H 'anthropic-version: 2026-10-21' \
    --aws-sigv4 "aws:amz:$AWS_REGION:aws-external-anthropic" \
    --user "$AWS_ACCESS_KEY_ID:$AWS_SECRET_ACCESS_KEY" \
    -H "x-amz-security-token: $AWS_SESSION_TOKEN" \
    -H "anthropic-workspace-id: $ANTHROPIC_AWS_WORKSPACE_ID"
```

`$AWS_REGION` appears in both the host and the signing string, and `$DESTINATION_ID` is the destination's `tdst_...` ID. A destination deleted this way can't be read, listed, or restored.